Before reporting cross-organization figures from a Claude for Government tenant usage key (beta), a script can check that the Analytics API response holds all the requested days. It compares the request's `ending_at` with a timestamp in the response, and the range is fully included when that timestamp is equal or later. Even then a day's numbers may go up, which is why reported figures should be saved as a copy. The timestamp is `data_refreshed_at`, which falls on midnight UTC and is `null` if none of the range's days can be read yet.